**Q: I installed the commerce-builder plugin and noticed a skill about prompt caching. What is it for, and when would it come up?**

That is `commerce-prompt-caching`, one of the skills in commerce-builder, the Claude Code plugin in the anthropics/commerce-agents GitHub repository. It describes how the repository's reference shopping and merchant agents assemble requests so that the cached part stays stable between calls. It covers five topics: the split between static system text and per-request context, the fixed tool list, the rolling conversation breakpoint, which config fields are prompt bytes (meaning they render into the prompt), and verification.

Its description names three occasions for loading it: when you are writing or reviewing a commerce agent's prompt assembly, when cache reads are zero, and when a turn's latency or cost is the question.